Get Bundle is the Claude Tag endpoint in Anthropic's beta organization API that returns one Bundle by its identifier.

```
GET /v1/organizations/claude_tag/bundles/{bundle_id}
```

The response does not include what the Bundle grants. Four other endpoints cover that: Get Bundle Plugins returns its Plugins, Get Bundle Repositories returns its repositories, List Bundle Credentials returns its credentials without any secret, and List Bundle Domains returns its domains.